**Worked example: scaling a car insurance support agent on the Claude API**

Suppose a team runs a Claude-based chatbot for a car insurance company. At first it answers product questions and produces quotes through tool use, the feature that lets Claude call functions supplied by the application. Over time, customers also ask it to look up policy details and account balances, and the team wonders whether to restructure the application.

Before adding any architectural layer, the team tries two less exhaustive options. It revises its prompts using prompt engineering, to be sure it is getting the most from them. It then adds further tools to the prompt, knowing that these can include prompt chains (sequences of linked prompts), and tests whether the chatbot now achieves the required functionality.

Imagine that the range of requests keeps widening until the tasks are incredibly varied. At this point a separate intent classifier becomes worth considering. The classifier is a step that sorts the customer's initial query by purpose. The team sketches a decision tree:

1. The first customer query enters the classifier.
2. The classifier's result selects a specialized conversation, such as one for quotes or one for existing policies.
3. That conversation runs with its own tools and its own system prompt.

The design has a price that the team records alongside the sketch. Classifying the query is an additional call to Claude, so customers may experience higher latency than they would without the routing step.